Changing a campaign that already exists requires an id, and the Claude Commerce Agents merchant agent takes that id from what `get_campaign_performance` returned. New drafts, copy changes and budget moves all go through one tool, `stage_campaign`, and wait there for human approval. Claude receives these instructions from the `marketing-campaigns` skill in the anthropics/commerce-agents repository.